**Risk detection** is the name of the page where administrators of self-hosted Claude Managed Agents can read a check's cost. The figure refers to the last completed check, meaning the most recent run of session reviews that finished. Those reviews are Claude Haiku 5.5 calls, and the actual billing for them is handled by the server's inference provider.